`/close` is the Abo Fles plugin's close check, run before an archive. Its Claude marketplace listing says it writes Now and memory, runs the evidence inventory, and lets the close agent judge the `Close:` rules and the chat's decisions. The inventory step is:

```
memo.py close-check
```

The close agent, `abofles-close`, judges each `Close:` rule and every decision or standing rule said in chat against the memo.